Two agents share a dashboard at a translation agency. The glossary checker runs on Claude Opus 4.5, and the style reviewer runs on a newer model. Both live in Claude Managed Agents, and a new hire writing the runbook wants one sentence that explains how they reason.

It takes two sentences, because Managed Agents chooses the thinking mode by model generation. For the glossary checker, a Claude 4.5 model, the platform enables manual thinking with a fixed budget that it sets and the developer can't alter. For the style reviewer, on a newer model, it uses adaptive thinking.

Neither agent accepts a developer-chosen `budget_tokens` value. That parameter belongs to extended thinking, a deprecated setting that is limited to the Messages API and not available in Managed Agents. The runbook's tuning instruction is the same for both agents: set effort on the agent's model.